**Q:** Our speedup means altering a database schema and adding a caching layer. My understanding is that Anthropic steers that kind of job to Claude Code rather than the browser chat. Correct?

**A:** Yes. In "Optimize code performance quickly" (October 6, 2025), Anthropic calls Claude Code's terminal integration essential for implementing optimizations that touch database schemas, API contracts, or caching layers. Your change involves two of those three. Claude Code is an agentic terminal coding tool that integrates with your development environment, and the article says it can directly implement optimizations across multiple files. Claude.ai, the web interface, is positioned in that article for investigating a specific slow function or getting a second opinion on performance tradeoffs.